Attendees hear about it when Claude creates or changes a calendar event through the Microsoft 365 connector, because Microsoft 365 sends out an invitation or update notice automatically. The calendar write carries no tag showing that an agent initiated it, and currently neither do file writes or Teams messages. Email is the case that is labeled: each message Claude sends with the connector's write tools includes an attribution header marking it as agent-initiated.